**Q: Am I right that setting up Anthropic's On-Call Kit can't page anyone while we're still configuring it?**

A: Yes. Setup for the On-Call Kit (anthropics/oncall-kit) runs in five gated phases: Phase 0 Discover, Phase 1 Mine, Phase 2 Interview, Phase 3 Validate and Phase 4 Install. Each gate is a hard stop, at which Claude delivers the phase's output and waits for a human to sign off. Nothing activates before Phase 4. After Install comes shadow mode, a trial phase in which Claude's diagnoses go to a review channel until they prove reliable, while humans handle incidents as before. Nothing pages anyone until after shadow mode.